A developer creating an insurance intake assistant has begun sketching a custom retrieval layer to feed Claude the right guide or helper script at the right moment. Before building it, she asks whether Claude could simply browse a folder.

Agent Skills on Claude Platform work that way. Skills run in a code execution environment that gives Claude filesystem access, bash commands and code execution. Each Skill exists as a directory on a virtual machine, for example:

```text
skills/pdf/
  SKILL.md
  forms.md
  reference.md
  extract_fields.py
```

Claude handles these files with the same bash commands a person uses to navigate a computer: it reads `SKILL.md` for the main instructions, opens referenced files and runs scripts. In the Messages API, she lists each Skill's `type` and `skill_id` in `container.skills` and includes the code execution tool, whose container the Skills run in.